**Q: Say Claude is redrafting for one gap and spots another provision that clearly clashes with the same rule. In the claude-for-legal redraft skill, does it fix both?**

A: No, it flags the second one. When a provision is clearly out of step with the rule but wasn't part of the original gap, Anthropic's `/regulatory-legal:policy-redraft` skill tells Claude not to fix it silently. The issue goes into the reviewer note near the top of the memo, using this wording: "While redrafting for [GAP-ID], I noticed [other provision] appears to have a related issue with [requirement]. Not included in this redraft. Consider a follow-on gap." The redraft itself stays limited to the gap you started with.